The required fields of a request to Claude on Google Cloud's Vertex AI are four in number. Google Cloud credentials authorize the request on Google Cloud. The model field gives the name of the specific model to use. Messages is a list that contains the user's input text. Max tokens limits how many tokens, the small chunks of text that a model works with, the model can generate. Every request must include all four.